**Deconvolving spatial transcriptomics data with Claude**

Deconvolution of spatial transcriptomics data can be approached with Stereoscope, cell2location, Tangram or DestVI, and a scientist may want guidance on which to select and how to tune it. Claude gains coverage of these four methods from a skill that installs in Claude Code or uploads to Claude.ai. That skill is the scVI-Tools skill bundle, whose ZIP file is the `scvi-tools` skill.